# Worked example: two Macs running the Claude Science desktop app

This example concerns the standalone Claude Science desktop app, which has closed. Access ended on December 16, 2026 (January 8, 2027 for Enterprise), and Claude Science is now in Claude.

An admin manages two Macs where Claude Science opens in a browser tab. On Mac A, device management installed the app as root. On Mac B, the member's account owns the app and can replace it. Both have this in config.toml:

```toml
[update]
auto_update = false
```

**Which Mac can change form?** An update installed from inside the app can switch Claude Science from a browser tab to its own window, provided the member's account owns the installed app and can replace it. Mac A never switches. Mac B can, and once the owning account switches it, every account that opens that copy gets the window.

**Does the setting prevent that?** It doesn't. `auto_update = false` turns off the background check for updates, and the member can still check for and install one from inside Claude Science. If Mac B does switch, the key needs version 0.1.69 or later.

**What must the admin add?** Claude Science in its own window has the bundle identifier `com.anthropic.claudescience`, which makes it a different app to macOS than the browser-tab form. The admin adds an entry for that identifier to any Privacy Preferences Policy Control (PPPC) profile that grants Claude Science access.

**Does the allow-list rule change?** A rule written on the Apple Team ID `Q6L2SF6YDW` can stay as it is. It covers both forms of the app, along with helper programs signed with identifiers such as `com.anthropic.claudescience.helper`.